**Reporting on a run directory with a nonstandard layout**

Eval results stored in a different shape from the one `/claude-api hillclimb` writes can still be displayed by the claude-api skill's full viewer, `build-report.mjs`. Three pieces of translation are needed: raw content blocks are assembled into `Turn[]`, `usage` is used to compute `RepResult.perf`, and the metrics are declared. Code doing this according to the skill's report schema usually runs to a few dozen lines and goes straight to `render()`. That code is called an adapter.